Lukas maintains a repository where an automated reviewer posts an approve-or-reject comment on every pull request under its own bot account. His teammates act on those comments, sometimes holding a merge because of them. He wants design guidance for an agent whose words affect other people's work this directly.

The AWS Startups Solution Architecture plugin in the Claude marketplace includes a skill named agentcore-patterns. According to its listing, the skill should be used when an automated agent's output is published under its own identity and carries weight in someone else's work. The listing's example is a reviewer whose verdict lands on a pull request. Lukas's bot meets both conditions: it signs its own output, and colleagues depend on that output. That makes agentcore-patterns the skill in this plugin that fits his case.